**Which workspace ID does Claude Tag's List Slack Channels call want? I've been passing the `id` from the workspace object.**

That is the wrong one. The `slack_workspace_id` query parameter of `GET /v1/organizations/claude_tag/slack_channels` (Claude API, beta Claude Tag organization API) takes Slack's own identifier for the workspace, not the workspace object's `id`. It is the same value that a channel object carries in `slack.workspace_id`, for example `T0123ABCD`:

```json
"slack": {
  "channel_id": "C0456EFGH",
  "workspace_id": "T0123ABCD"
}
```

The parameter is a string and it is required, so every request to this endpoint must include it, as in `?slack_workspace_id=T0123ABCD`.